If you are reading the policies for Enterprise Frontier Safeguards (beta) customer-owned storage on Amazon S3, expect `kms:DescribeKey` on just one of the seven IAM roles, alongside `kms:GenerateDataKey` and `kms:Decrypt`. That role handles test objects: under `verify/` it writes them, reads them, deletes them and their versions, and lists object versions. Reading the bucket's configuration, listing `inventory/`, and reading the inventory report manifests there are within its reach too. The role's name ends in `verify`.